**Q: Mantle doesn't offer one of the models my team depends on. Am I stuck choosing between Mantle and the Invoke API in Claude Code?**

Not if you connect without a gateway. Mantle, the Amazon Bedrock endpoint with the native Anthropic API shape, may not include every model you use today, so Claude Code can call both endpoints from one session. Set both variables:

```bash
export CLAUDE_CODE_USE_BEDROCK=1
export CLAUDE_CODE_USE_MANTLE=1
```

Routing then depends on the model ID. Any ID in the Mantle format (an `anthropic.` prefix and no version suffix, like `anthropic.claude-sonnet-5`) goes to Mantle. Every other ID is sent to the Amazon Bedrock Invoke API. With both active, `/status` displays `Amazon Bedrock + Amazon Bedrock (Mantle)`.